# Choosing a group pattern for Claude Enterprise

In Claude Enterprise, nearly every control (surfaces such as Claude Code, connectors, governance, caps) is configured for a group, a named set of members. A handful of settings are organization-wide ceilings instead. The shape of the groups therefore decides where controls can differ, and there are three patterns to choose from.

**Do controls only need to vary by department?** Mirror the company's org chart, with one Claude group per department or team. This shape typically exists in the identity provider already, and all later controls land on department lines. The cost is that a risk boundary running across departments has nothing to attach to until a group is added for it.

**Does a regulated function need at least one control tighter than its parent department?** That control is usually connectors, governance or visibility, and department groups alone can't express the boundary. Tier by risk: build a small number of groups that cut across departments by how sensitive the work is. The cost runs the other way, since an everyday control that varies by department has no group shaped for it.

**Do everyday controls fit departments, while one boundary fits inside none of them?** Take the hybrid approach: department groups for everyday controls, plus a dedicated group carved out where the boundary sits. Companies that need a risk boundary typically end up here. Keep the carved-out members out of the broad group. A member of several groups receives the union of their roles, and that rule can't take a permission away.

Whichever pattern is in place, a wish to scope a control to "just these three members" or "everyone except contractors" likely means the organization needs another group.